**We've enabled the HIPAA configuration for Microsoft Foundry. Can our developers now work on files with patient records in the Code tab of Claude Desktop?**

No. Claude Code through Microsoft Foundry isn't a HIPAA Eligible Service, and neither is Cowork. Enabling the HIPAA configuration doesn't change that. In Claude Desktop on third-party (3P), the mode that routes inference through your configured provider, keep protected health information (PHI) out of every Code and Cowork session that uses Microsoft Foundry. Messages sent from the home screen are included, because Unified Claude is on by default and starts a Cowork session for each one.

What is eligible is Anthropic's API accessed through Microsoft Foundry, Hosted on Anthropic or Hosted on Azure, with the HIPAA configuration enabled and a BAA with Anthropic.